The deploy to Fly.io has finished, and Amara, a developer advocate hosting Agent Battle from anthropics/cwc-workshops, has a running event server and two generated keys. She still has to tell participants' machines where to connect, and she must decide which key to hand out.

She adds the server's address to the repository's `.env.event` file and pushes:

```bash
EVENT_URL='https://<app-name>.fly.dev'
```

`WORKSHOP_KEY`, the shared secret that bots use to post scores and register with the relay, goes into the same file under the name `LEADERBOARD_KEY`. `ADMIN_KEY`, which opens the admin panel, stays with the presenter.

On Fly.io the URL never changes, so the address she pushed remains valid. Restarts are a button in the Fly dashboard, and the leaderboard snapshot lives on the volume created during setup.